A request such as "create a sales dashboard" can return just a polished result, while Claude handles the design reasoning out of sight. Behind that output, Claude builds something functional first, elevates it, interrogates the typography, color, layout and spacing, and draws on references like Stripe, Linear, Apple, Bauhaus and Swiss design. The design thinking appears only when the user asks for it. These steps can all be written into a design Skill, Claude's way of packaging a process for reuse across conversations.